A student joining a housing clinic has never studied landlord-tenant law and hopes the twenty-minute onboarding will teach it. The `/ramp` skill, the student walkthrough in the legal-clinic plugin of Anthropic's claude-for-legal repository, does not teach substantive law. It offers practice-area orientation, not a doctrinal course. In practice, that means it explains what the clinic handles and what it doesn't, who the clients are, which courts are involved and how cases are tracked, and it runs exercises with a fake client. A practice intake may raise an issue such as a habitability defense, but the student has to learn the underlying doctrine outside `/ramp`.